Carta's integration for Claude serves investors as well as cap table customers. For investors, the Carta listing on the Claude marketplace names four kinds of information that the integration makes accessible: investment metrics, fund performance, accounting data and company financials. The listing says investors can access this information "instantly," which is its own wording for the speed of access.